**`federation.rules.workspaces.remove` (Anthropic Python SDK, beta)**

`client.beta.organization.federation.rules.workspaces.remove(workspace_id, *, federation_rule_id)` removes a workspace from a federation rule. It sends DELETE /v1/organizations/federation_rules/{federation_rule_id}/workspaces/{workspace_id} and returns a `WorkspaceRemoveResponse`. The first argument is `workspace_id`. The `*` in the signature makes `federation_rule_id` keyword-only, so it has to be passed by name. The method is in the SDK's `beta` namespace.

```python
# client is an Anthropic Python SDK client
response = client.beta.organization.federation.rules.workspaces.remove(
    workspace_id,
    federation_rule_id=federation_rule_id,
)
# -> WorkspaceRemoveResponse
```